**Worked example: retiring an unused range from the IP allowlist in Python**

A warehouse has closed, and its range `203.0.113.0/24` carries no more traffic. The task is to drop it from the organization's IP allowlist using the beta Admin API methods in the Claude Python SDK.

A write replaces the stored list, and whatever it omits is removed. Removing one range therefore means sending all the others:

```python
import anthropic

client = anthropic.Anthropic()

allowlist = client.beta.organization.ip_allowlist.retrieve()
keep = [r for r in allowlist.ip_ranges if r != "203.0.113.0/24"]

updated = client.beta.organization.ip_allowlist.update(
    ip_ranges=keep,
    ip_ranges_version=allowlist.ip_ranges_version,
)
print(f"ranges: {', '.join(updated.ip_ranges)}")
```

A bug in the filter that left out extra ranges could block users and other systems in a single call, and the API would catch little of it. Its only check on what the list keeps is that the caller's own address is still covered, and it makes that check only while the allowlist is on. With the allowlist on, the script itself must also run from a listed address, and IPv4 and IPv6 each need their own range.

Two checks belong before the `update` call. If this is the first write through the API, look at `enforcement.admin_access` in the read response to confirm that there is a way back in after a bad write. Also confirm that the range is truly finished with, because a removed range that is over the allowlist limits can't be added back.

The removal is not instant. It can take up to 15 minutes to reach traffic, and some connections in Claude Enterprise take longer. During that time, watch applications for 403 responses and add any address that turns out to be needed.